**Strings to grep for from the November 2024 retirement**

*Cleaning dead model IDs out of a monorepo. Full list for Claude 1 and Claude Instant, please.*

Seven IDs were retired together on November 6, 2024, four from Claude 1 and three from Claude Instant:

```
claude-1.0
claude-1.1
claude-1.2
claude-1.3
claude-instant-1.0
claude-instant-1.1
claude-instant-1.2
```

The Claude 1 line ends at 1.3 and the Instant line ends at 1.2. Retired means a model is no longer available, so requests to any of these fail; on the Claude API, the Messages API returns a 404 `not_found_error`. Every match in your repo can point to the recommended replacement, `claude-haiku-4-5-20251001`. The date applies to Anthropic-operated platforms, while partner-operated platforms such as Amazon Bedrock set their own retirement schedules.